Request splitting, meaning one Claude API call that gets the answer and a second that gets the JSON, was tested with Claude Sonnet 5.5 on reasoning tasks such as totaling figures or ranking items. It produced high answer accuracy along with high JSON compliance. The drawback was expense: both cost and latency were very high. A single request with adaptive thinking, plus a think-first system prompt line or `xhigh` effort, is the other route to accuracy on these tasks.